`async_tools` is a create-only field on Claude Managed Agents sessions. It determines whether the agent may continue working while tool calls run, and its value is fixed by the request that creates the session. No session update turns async tools on, and none turns them off. The restriction therefore works in both directions: a session made without the feature stays without it, and a session made with it keeps it.